**Q: I was hoping to put the Claude for Manufacturing floor schematic on a screen as a live, to-scale picture of the shop and stop printing the OEE table. Will that work?**

No, on all three counts. The floor view in the plugin's `daily-production-report` skill is not live: it shows the state at the last export, and it says so. It is also not to scale, since machine positions on the schematic are approximate. And it does not replace the table of OEE (overall equipment effectiveness). That table stays below the schematic and carries the three components for every asset, which are availability, performance and quality. The schematic is a map of figures the report already computed.